An academic researcher is drafting a phase 2 protocol before her department has chosen software for entering trial data. She also has no agreed deadlines for sites and worries that this will block the draft.

The clinical-trial-protocol skill in Anthropic's anthropics/healthcare repository leaves room for both gaps in its Section 10.9 template on electronic data capture (EDC). Claude is told to name the eCRF (electronic case report form) system, for example "Medidata Rave" or "REDCap", or to state "TBD". Sites reach the eCRF through a secure web browser, with role-based access control and unique usernames and passwords, and are trained on it before use.

Deadlines appear as placeholders with example values. Data are entered within [X] days of a visit (e.g., 3-5 business days), and sites respond to data queries within [X] days (e.g., 5 business days).